# Troubleshooting: a Claude Code setting works locally but not in a cloud session

**Symptom.** A permission rule, hook or default model applies when you run Claude Code on your laptop, whether in the terminal, the VS Code or JetBrains extension, or the desktop app. After you start a cloud session on the same repository, the setting has no effect.

**Cause.** Those four local surfaces agree with each other because they read one set of settings files on your machine. A cloud session runs on another machine, where only some of those files are read. Find the file that holds the setting and compare it with the cases below.

**The key is in `~/.claude/settings.json`.** This user file applies to you across all projects on your own machine and goes no further. Neither a cloud session nor a teammate's computer gets anything from it. If the setting is something the whole project needs, such as a team permission or a hook, move it to the project's `.claude/settings.json` and commit that file.

**The key is in `.claude/settings.json`, but the file is uncommitted.** The shared project file travels through version control. Before the commit it is an ordinary file on your disk that nobody else has. Commit it so that it reaches the cloud session and your teammates' clones.

**The key is in `.claude/settings.local.json`.** The project local file applies to your own copy of that one project only.

**The key comes from your organization.** Managed settings, which carry security policy and compliance requirements, have three delivery routes: a `managed-settings.json` file, an MDM policy, and server-managed settings from the claude.ai console. A cloud session receives only the server-managed kind, so a policy delivered by file or by MDM will be missing there.